An aquarium's small IT crew proposes making every technician an administrator of the animal-care scheduling agents, reasoning that it saves time whenever an environment needs changing. Keepers, meanwhile, store their MCP tokens in vaults on the same self-hosted Claude Managed Agents server.

The `admin` role reaches those vaults. An administrator can start a session that uses any user's vault, so the role should go only to groups trusted with every user's MCP tokens. If that describes two people, put them in a dedicated group and map its exact name in the single sign-on issuer entry:

```yaml
roles:
  - group: cma-admins
    role: admin
```

The other technicians can hold `developer` or `user`. Those roles see and change only what the caller created, and they can still list environments, read them, and run sessions in them.